**Where are the ID and author of a plugin installation setting?**

*I changed who can use one of our Claude Enterprise plugins. The object I got back has no `id` and no author, and the plugin's `updated_at` didn't move. How am I supposed to track this?*

All three observations match how the Plugins API works. A `plugin_installation_setting` object has no `id`. You identify it by the pair `(plugin_id, target)`, where the target is the whole organization or one group.

The setting itself stores no actor. To learn who made the change, look at its `plugin_installation_preference_updated` activity event, since setting a value is recorded on the Compliance API Activity Feed. The plugin's `updated_at` is left alone by this write, so polling that field will not reveal changes to installation settings.